# The MCP Inspector: One Package, Three Clients

The Model Context Protocol (MCP) has a reference developer tool for testing and debugging servers, called the MCP Inspector. It is distributed as a single package, `@modelcontextprotocol/inspector`, which puts three clients behind one binary: a Web client, a CLI client and a TUI (terminal UI) client.

No installation step is needed, because the Inspector runs directly through `npx`. The machine must have Node.js 22.23.4+, 24.22.1+ or 26.12.1+.

Running `npx @modelcontextprotocol/inspector` executes a binary named `mcp-inspector`. This binary is a thin launcher with two responsibilities. It handles `-h` / `--help`, and it reads the mode flag that picks a client: `--web` (the default), `--cli` or `--tui`. Only one mode may be given, and a command with two stops with `Specify at most one of --web, --cli, or --tui.`

The three clients differ in presentation but sit on one shared core, so a connection behaves identically whichever one opens it. Four things are common to all of them:

- the transports
- the configuration files
- the OAuth state kept on disk
- the protocol-era negotiation, which settles between legacy operation and the modern 2026-07-28 protocol

Coverage extends past the base protocol. The Inspector supports five official extensions: MCP Apps, Skills, Tasks, Events and Enterprise-Managed Authorization. MCP Apps are rendered in the web client. The Inspector can also read Server Cards, defined in SEP-2127, and uses them to import, compare and check HTTP servers.